`thinking:` is optional on Claude Opus 5, and leaving it out of a Ruby SDK `client.messages.create` call runs adaptive thinking, since thinking is on by default for that model. Passing the argument below gives the equivalent result. Opus 4.8 and Opus 4.7 treat omission differently: on those models, a Claude API request without the parameter meant no thinking.

```ruby
thinking: { type: "adaptive" }
```